**A proxy that only rewrites the JSON text**

Requests to Claude Mythos 5.1 sometimes pass through a proxy that decodes the body and encodes it again, with keys sorted and indentation removed. If the values themselves are untouched, the thinking blocks in that conversation stay valid. The Claude API works from parsed JSON, so a different textual layout isn't a change. A proxy that alters content in `system`, `tools`, or an earlier message is another matter: that fails the prefix check, which models with preserved thinking run on every request that sends thinking blocks back.